`created_by_me` appears twice in the `anthropic_beta_bedrock_memory_stores` data source of the Anthropic Terraform provider (public beta). As an optional Boolean argument, it defaults to false, and setting it to true returns only memory stores that the caller created. As a read-only Boolean on each entry of `items`, it is true when the caller that made the list request created that store and false otherwise.

```hcl
data "anthropic_beta_bedrock_memory_stores" "example" {
  created_by_me = true
}
```